The prompts and responses exchanged in an agent session are kept by Anthropic, together with the rest of that session's data, whenever Claude Managed Agents runs it. A team using its own storage and its own review on Claude Platform should know that this data falls outside that arrangement, which is Enterprise Frontier Safeguards.